Priya leads a four-person team that ships a booking app from GitHub. Pull requests pile up faster than anyone can read them, and last month an off-by-one error on an empty date range slipped through a tired Friday review. She wants a second reader on each change.

Code Review, a Claude feature for Team and Enterprise plans, fits this need. Claude reviews the pull requests in GitHub repositories: several agents read each change together with the code around it and look for problems such as logic errors, security vulnerabilities and broken edge cases.

Priya should keep her team's own checks in place. Code Review relies on AI, so it may miss bugs, security vulnerabilities or other issues. A review that comes back with no findings is not evidence that the code is error-free or secure.